**Where do I change the model or effort level in Claude?**

Use the model menu, which sits next to the send button. Both settings are there: the model and the effort level.

For a task like drafting an investment memo, start with your default model. If the memo falls short, open the model menu and raise the effort level, and move to a more capable model only if it still falls short. For quick work such as brainstorming or simple formatting, lower the effort level in the same menu first, then try a less capable model if you want faster answers still.